To trace individual failures, the developer of a knitting-pattern converter stamps each failed Claude API call with a timestamp and a counter of her own. Her Go program can record the request's real identifier instead. When the API answers with a non-2xx response, the Claude API Go SDK returns an `*anthropic.Error`, and that value holds the request ID in `RequestID`, next to `StatusCode`:

```go
var apierr *anthropic.Error
if errors.As(err, &apierr) {
    log.Printf("status=%v request=%v", apierr.StatusCode, apierr.RequestID)
}
```

Both fields become reachable only after `errors.As` unwraps the error and returns true. A request ID looks like `req_011CSHoEeqs5C35K2UUqR7Fy`. Transport-level failures, such as a `*url.Error`, are not `*anthropic.Error` values, so this block skips them and they need their own log line without these fields.